**Which credentials each provider needs when running Claude Code in GitHub Actions**

A workflow that reaches Claude through Amazon Bedrock or Google Vertex AI has to log in with OIDC (OpenID Connect), because those two providers use OIDC exclusively. A workflow that calls the Anthropic API directly needs an API key or an OAuth token instead, and this direct route is the default. These three routes are the authentication choices offered by `anthropics/claude-code-base-action`, the Claude Code Base Action for running Claude Code in GitHub Actions.